**Two formats for External Storage IDs**

An External Storage identifier that looks like `arn:<partition>:s3:::<bucket_name>` is a bucket ARN, with `<partition>` standing for the partition of the bucket's region. That format appears through Claude Platform on AWS, for storage whose `provider_config.type` is `aws`. Otherwise the identifier begins with the prefix `estrg_`. Either form is reported in the `id` attribute of the items returned by `anthropic_beta_external_storages`, a data source in the Anthropic Terraform provider.